**`result.to_input_list()` and `conversation_id`: Claude Agent SDK equivalents**

`result.to_input_list()` with re-sending and `conversation_id` are the OpenAI Agents SDK's two session modes, and each has a counterpart in the Python Claude Agent SDK. The first, where the client holds history in memory, becomes reusing one open `ClaudeSDKClient` and calling `.query()` on it again. The second, which is server-side and survives process restarts, becomes `resume=session_id`. That option also survives restarts, but its transcript is written to local disk.